**Did Anthropic stop growing Project Glasswing once Claude Mythos 5 reached Claude Security?**

No. In the same August 21, 2026 announcement that brought Claude Mythos 5 to Claude Security, its codebase vulnerability scanner, Anthropic said it was continuing to expand access to Claude Mythos through Project Glasswing. Glasswing is the effort, launched in April, that put Claude Mythos Preview and its successor Claude Mythos 5 in the hands of a small group of organizations securing the world's most critical software. Anthropic said the continued expansion was happening in collaboration with its partners in the U.S. Government. Its focus was on protectors of critically important infrastructure that meet strict security control requirements.